"Can't we just stay on the old API version?" asks the founder of a wedding-speech drafting service. Her app sets its own creativity level on every request, and she wants to adopt a Claude 4.7 or later model without giving that up.

Staying behind doesn't preserve the setting. Claude API version `2026-10-21` removed `temperature`, `top_p` and `top_k`, but the earlier versions also return a 400 error when one of them has a non-default value and the model is Claude 4.7 or later, or Claude Mythos Preview. Her custom `temperature` would therefore fail on the new model whichever API version she picks. The route Anthropic recommends is to omit the parameter and guide model behavior with prompting. Her developer drops `temperature` and adds an instruction such as "Write a warm, lightly teasing toast and avoid stock wedding phrases."